**Q: I've wired up a few integrations before, so I figure I need to generate an Addepar API key and fill in some config before Claude can use the Addepar connector. Where do I put the key?**

There is no key to enter. The Addepar MCP connector, which brings a firm's Addepar portfolio data into Claude, is set up by authenticating with your Addepar account. Its Claude marketplace listing states it directly: "Simply authenticate with your Addepar account. No API keys or manual configuration required." The listing page has an "Add to Claude" button. Once you have signed in with your Addepar account, you can ask Claude questions in plain language about things such as a household's holdings, performance or transactions.